Marta maintains the backend for a small bike-rental shop and wants Claude Code to raise a warning only when an edit touches a secrets file and also adds something containing the word KEY. Either signal alone is too broad for her.

The hookify plugin, in Anthropic's claude-plugins-official repository, handles this with a single rule. A hookify rule is a markdown file with YAML frontmatter, and that frontmatter can hold a `conditions` list that checks several fields at once. Every condition names a `field` to inspect, an `operator` for the comparison and a `pattern` to compare against. All conditions must match for the rule to trigger.

```markdown
---
name: warn-sensitive-files
enabled: true
event: file
action: warn
conditions:
  - field: file_path
    operator: regex_match
    pattern: \.env$|credentials|secrets
  - field: new_text
    operator: contains
    pattern: KEY
---
```

An edit to `.env` whose new text lacks `KEY` satisfies only one condition, so Marta sees no warning.